Internal use or customer use is the choice that Anthropic's Verification Portal can put to you for a cloud account as you link it. The question comes up within the Enterprise Frontier Safeguards (beta) application, which companies on Claude Platform, Claude Platform on AWS and Claude Models on Google Cloud (Anthropic managed) submit in the portal. Get the answer right the first time, because switching it later can take a support request.